Subagents are narrowly scoped helper agents that Claude can delegate to in the middle of a task. Anthropic's legal industry guide contrasts them with skills: a skill tells Claude how to do something, whereas a subagent is an agent running in its own context window with its own system prompt and tool access. It completes one bounded job, such as checking a citation, extracting a clause or auditing defined terms, and then reports back.